**Which Claude Code managed policy outranks which**

A policy that arrives remotely, whether as server-managed settings from claude.ai or through a Claude apps gateway, has top priority in Claude Code. Below it is device policy set through MDM or the operating system, which means the plist on macOS or the HKLM registry key on Windows. Files come third, with `managed-settings.json` and the `managed-settings.d/*.json` files counting as one merged source. The HKCU registry is last. These four levels make up Claude Code's ranking of managed settings sources.